# Decision guide: which MCP connector beta header to send

The MCP connector lets a Claude Messages API request use tools on remote Model Context Protocol (MCP) servers. It is in beta, and like any beta feature of the Claude API it is switched on by putting the beta's name in the `anthropic-beta` HTTP header. Names of several betas go in that header separated by commas.

Every connector beta name begins with `mcp-client`, and each one selects a different version of the connector. Two capabilities separate the versions: pinned tool lists (fixing the set of tools Claude receives from a server) and images returned by tools.

| Beta header | Pinned tool lists | Images from tools |
| --- | --- | --- |
| `mcp-client-2026-11-21` | Yes | Yes, except images the API leaves out |
| `mcp-client-2026-09-15` | Yes | No |
| `mcp-client-2025-11-20` | No | No |

**Do the tools return charts or screenshots that you need?** Only `mcp-client-2026-11-21` fits.

**Do you want a stable tool list but no images?** Either `mcp-client-2026-09-15` or `mcp-client-2026-11-21` works.

**Do you need neither?** `mcp-client-2025-11-20` also connects to servers, without either capability.

**Will a server join after the conversation has begun?** Take the MCP header you use for pinned tool lists and add `inline-tools-2026-09-15` beside it:

```
anthropic-beta: mcp-client-2026-09-15,inline-tools-2026-09-15
```

Whatever the answers, pick a single MCP header, and make sure your platform accepts it. Betas for other features can travel with it freely, but connector versions are not meant to be stacked. Pairing `mcp-client-2026-11-21` with any second `mcp-client` name makes the request return a 400 error.